**`event.error` on `SessionError` (Rust)**

`event.error` holds the problem described by a `SessionError` event in a Claude Managed Agents stream, part of the beta API. The matching arm logs the value and lets the loop continue, with no `break` or `return`. The decision to exit rests on status events: a session that gives up emits `SessionStatusIdle` or `SessionStatusTerminated` afterwards.

```rust
// Event = BetaManagedAgentsStreamSessionEvents
Event::SessionError(event) => eprintln!("Session error: {:?}", event.error),
```